An organization that wants to put part of its Anthropic spend commitment toward partner products begins by contacting its Anthropic account team. The condition is that the commitment already exists, and what can be applied is some of it. The account team is the route to using that commitment across Claude-powered partner solutions on the Claude Marketplace.